**Q: What's `abuse_decision_received`? Also, do watch or mobile logins to Claude show up anywhere in the API?**

All of these are activity types in the Claude Compliance API feed, `GET /v1/compliance/activities`.

`abuse_decision_received` is recorded when an external anti-abuse service reports a consequential decision about a sign-in or sign-up attempt.

For devices, `apple_watch_login_succeeded` records that a user's Apple Watch was signed in to Claude through the Claude app on their iPhone, and `anonymous_mobile_login_attempted` records that an anonymous mobile login was attempted. Note the difference in wording: the watch type marks a success, while the anonymous mobile type marks an attempt. Any of the three names can go in the `activity_types[]` filter.